**Plugin error types moved out of beta (Anthropic Java SDK 3.22.0)**

`plugin_name_taken`, `registration_pending`, `scan_failed`, `scan_pending`, `skill_name_taken` and `unsupported_charset` each have error and details types that changed for beta plugin callers in Anthropic Java SDK 3.22.0 (2026-12-14). Those types lost their Beta prefix and moved out of the beta namespace. Plugin types that had been nested under each use became shared named types, and an installation setting's target lost its `organization_member` variant.